**Could someone give me a curl command for archiving a tunnel certificate? I can't figure out what JSON body to send.**

No body is needed. Archiving a certificate with the Claude API's Tunnels API is an empty POST, and the tunnel and certificate IDs travel in the URL:

```bash
curl https://api.anthropic.com/v1/tunnels/$TUNNEL_ID/certificates/$CERTIFICATE_ID/archive \
    -X POST \
    -H 'Content-Length: 0' \
    -H 'anthropic-version: 2026-10-21' \
    -H 'anthropic-beta: mcp-tunnels-2026-06-22' \
    -H "Authorization: Bearer $ANTHROPIC_API_KEY"
```

Set `TUNNEL_ID` to the tunnel's `tnl_...` ID, `CERTIFICATE_ID` to the certificate's `tcrt_...` ID, and `ANTHROPIC_API_KEY` to your key. The `anthropic-beta` header is required. If this is the tunnel's last non-archived certificate, the tunnel rejects MCP traffic until a new one is added. The Tunnels API is in research preview and may change without a deprecation period.